For any Claude model name lacking the "claude-3" prefix, the Claude Academy course "Building with the Claude API" enables file viewing and editing with a text editor tool stub named `str_replace_based_edit_tool` and typed `text_editor_20250728`. A stub is the brief object that identifies this built-in tool in a Claude API request. Written as a Python dictionary:

```python
{"type": "text_editor_20250728", "name": "str_replace_based_edit_tool"}
```

The developer's own code still has to perform the file operations that Claude asks for.